**Checklist before pointing an agent at GitHub**

Before an agent clones a repository or works toward a pull request, confirm three things. First, the platform is one of Claude Models on Google Cloud (Anthropic managed), Claude Platform on AWS, or the Claude API. Second, the calls go through the Managed Agents API. Third, requests carry the beta header `managed-agents-2026-04-01`. The capability is GitHub access in Claude Managed Agents, and it is a beta feature whichever model the agent uses.